`contact_center_outbound_campaign` is the prefix shared by four separate Zoom classic OAuth scopes for Contact Center outbound campaigns, as listed in the Zoom plugin's classic scopes reference in anthropics/knowledge-work-plugins. `contact_center_outbound_campaign:read:admin` covers listing campaigns and getting one. `contact_center_outbound_campaign:write:admin` covers creating a campaign and updating a campaign's status. `contact_center_outbound_campaign:update:admin` covers updating a campaign, and `contact_center_outbound_campaign:delete:admin` covers deleting one.